**I've run tech workshops for seniors for years, and the lesson topics are the easy part. My understanding is that the Senior Digital Skills Class plugin for Claude also deals with money and results. Have I got that right?**

You have. The plugin's marketplace listing names four things that come alongside the class topics: learner-safety boundaries, "honest funding leads" (the listing's own phrase), a cost sheet and pre/post outcomes. The funding leads and the cost sheet address the money side. Pre/post outcomes, meaning results compared before and after the class, address measurement. The learner-safety boundaries concern the older adults who attend. Lex from SigmaStudioz made the plugin for planning, funding, running and measuring a hands-on digital-skills class for older adults.